# Reference card: `tool_choice` for teams that call Claude from several languages

Services written in different languages share one Messages API parameter for controlling tool calls, under three spellings.

| Where | Spelling |
| --- | --- |
| Python, and the base parameter name | `tool_choice` |
| Java, PHP | `toolChoice` |
| C#, Go | `ToolChoice` |

The value is an object with a `type`.

| Value | Effect | Default when |
| --- | --- | --- |
| `{"type": "auto"}` | Claude determines whether to call a tool | the request provides tools |
| `{"type": "any"}` | A call is required, and Claude picks the tool | never |
| `{"type": "tool", "name": "send_email"}` | A call to the named tool is required, and other tools are not allowed | never |
| `{"type": "none"}` | Claude can't call tools | the request provides no tools |

The `tool` type also takes the tool's `name`.

**Model limits.** `any` and `tool` are the forcing types: neither permits a reply without a tool call. Both produce a 400 error, whatever the thinking settings, on these models:

* Claude Fable 5.2 and Claude Fable 5.1
* Claude Mythos 5.2 and Claude Mythos 5.1
* Claude Opus 5.6 and Claude Opus 5.5
* Claude Sonnet 5.6 and Claude Sonnet 5.5

Other models, such as Claude Opus 5, accept forcing. There it works with adaptive thinking and returns an error with manual extended thinking (`thinking: {type: "enabled"}`).

**Caching.** With prompt caching in use, a different `tool_choice` value from one request to the next invalidates the cached messages. The cached tool definitions and system prompt survive the change.